While building a morning briefing bot for a newsroom, a developer sees Claude ask for headlines and for weather in the same reply. His draft adds a separate user message to the history after each lookup finishes, and he is unsure whether that is the right shape.

The Claude Cookbook notebook "Extended thinking with tool use" (Anthropic Python SDK, Claude Sonnet 5.5, model ID `claude-sonnet-5-5`) groups them instead. Every `tool_result` block answering one assistant turn is gathered into a list, and the list becomes the content of a single user turn:

```python
full_conversation.append({"role": "assistant", "content": response.content})
tool_results = []
for tool_use_block in (b for b in response.content if b.type == "tool_use"):
    tool_result = run_tool(tool_use_block)  # your own dispatch function
    tool_results.append({
        "type": "tool_result",
        "tool_use_id": tool_use_block.id,
        "content": json.dumps(tool_result),
    })
full_conversation.append({"role": "user", "content": tool_results})
```

The user turn is appended once, after the `for` loop ends, and the follow-up request is sent after that.